**Reading token totals from a Bedrock session list**

How many tokens a Managed Agents session on Amazon Bedrock has consumed and generated can be read directly from the beta session listing at `GET /anthropic/v1/sessions`. The counts are running totals over every turn, not figures for the latest turn. The list limits them to `input_tokens` and `output_tokens`, each of which is optional, and the enclosing object may itself be null. That object is the session's `usage` field, typed `BetaManagedAgentsBedrockSessionListItemUsage`.

```json
{ "id": "sesn_011CZkZAtmR3yMPDzynEDxu7", "usage": null }
```